**Q: My long-running branch shows "Too many commits to tell who wrote it" on the Claude Approvals check. What does that mean, and how do I clear it?**

Your pull request has more than 250 commits, and it falls under an enforced policy in which a set excludes authors with `"!pr/authors"`. That item keeps out the known authors, the accounts GitHub names as having written or pushed a commit or opened the pull request. In `.claude/approvals.yml` it looks like this:

```yaml
seats: [{ count: 1, from: [humans, "!pr/authors"] }]
```

With both conditions met, GitHub lists the **Claude Approvals** check as **Action required** with that title. To clear it, have an author squash the pull request to 250 commits or fewer and force-push.